For a Claude Tag credential that should apply no matter which path Claude requests, don't use `/` as a prefix, since the API refuses it. Give the credential no prefixes instead: `path_prefixes` set to `[]` matches all paths, and a JSON `null` ends up saved as that same empty list. When an update in the beta Claude Tag API (Claude Enterprise organizations only) clears existing prefixes so that new requests match, it must also include the secret in `auth`.